**Installing dependencies for the claude-quickstarts `agents` project**

The `agents` project in anthropics/claude-quickstarts installs its two Python library dependencies, `anthropic` and `mcp`, with one pip command:

```bash
pip install "anthropic>=2.0.0,<3" "mcp>=2.0"
```

The specifier on `anthropic` pins that library to version 2.0.0 or later while keeping it below version 3. For `mcp`, the command sets only a lower bound of 2.0.